Say the credentials that one workflow thread relies on stop working in a Claude Managed Agents (beta) session. That thread's stream gets a `session.error`, as it would for a model or MCP server failure, and that alone doesn't end the dynamic workflow run. Should the thread fail and the workflow let the failure end the run, the reported type matches the one given for broken workflow code, a violated non-limit rule, or a failed thread creation allowed to end the run. All of these surface in `result.error.type` as `program_error`, which leaves the root cause unstated.